A developer at a property management firm allowed the maintenance ticketing host for Claude by sending only its name. Reading tickets matches the rule, yet creating one with `POST` doesn't. The cause is the defaults that the Claude Tag API (beta, Claude Enterprise organizations only) applies when a domain entry, a Bundle's allow or block rule, is added with `match` fields omitted.

An allow entry defaults to port `443`, the methods `GET`, `HEAD` and `OPTIONS`, and every path. `POST` has to be listed explicitly:

```json
{
  "match": {
    "hosts": ["tickets.example.com"],
    "methods": ["GET", "HEAD", "OPTIONS", "POST"]
  },
  "action": {"type": "allow"}
}
```

Block entries start from broader defaults. A block entry that names only a host covers every port, every method and every path.